Three offers are waiting on the desk of a talent lead at a logistics company, for staff in Sydney, Toronto and Singapore. He asks whether any of these places lets an employer end a job without cause or notice, as most US states do under employment-at-will. According to the hiring-review skill in Anthropic's employment-legal plugin (GitHub repository anthropics/claude-for-legal), none of them does.

For Australia, the skill lists Fair Work Act minimum notice periods, unfair dismissal protections and the NES. For Canada, it lists common law reasonable notice, which can run to months, along with ESA minimums and wrongful dismissal exposure. For Singapore and other APAC jurisdictions, it points to the Employment Act and contract-based protections. In all three reviews Claude is told to skip the at-will check and examine notice periods, probation terms, required particulars and mandatory clauses instead.